**`memory_handler` in `run_research_session`**

`memory_handler` is an optional argument of `run_research_session`, the Python agent loop in the Claude Cookbook context engineering example (March 20, 2026). It decides whether the research agent receives the Claude API memory tool. The spec for that tool is appended to the tool list only if a handler was passed:

```python
MEMORY_TOOL_SPEC = {"type": "memory_20250818", "name": "memory"}

tools = list(BASE_TOOLS)
if memory_handler is not None:
    tools.append(MEMORY_TOOL_SPEC)
```

`BASE_TOOLS` holds the agent's three custom tools. Baseline, clearing and compaction runs do not get the memory tool.